# Worked example: reading a tool call in a Compliance API chat export

The Compliance API's Get chat messages endpoint (`GET /v1/compliance/apps/chats/{claude_chat_id}/messages`) returns this message after a user asks about open support tickets:

```json
{
  "id": "claude_chat_msg_jkl012",
  "role": "assistant",
  "created_at": "2025-06-07T08:10:05Z",
  "content": [
    {
      "type": "tool_use",
      "id": "toolu_01Abc",
      "name": "search_tickets",
      "input": "{\"query\":\"dashboard\",\"status\":\"open\"}",
      "truncated": false,
      "integration_name": "Example Integration",
      "mcp_server_url": "https://mcp.example.com"
    },
    {
      "type": "tool_result",
      "tool_use_id": "toolu_01Abc",
      "name": "search_tickets",
      "is_error": false,
      "integration_name": "Example Integration",
      "mcp_server_url": "https://mcp.example.com",
      "content": [
        {
          "type": "text",
          "text": "2 open tickets: #1042 Dashboard loads slowly; #1057 Export button missing"
        }
      ],
      "truncated": false
    },
    {
      "type": "text",
      "text": "There are two open tickets: one about slow loading and one about a missing export button.",
      "truncated": false,
      "thinking_redacted": false,
      "added_as_context": false
    }
  ]
}
```

**Sender.** The `role` is `"assistant"`, and the only other possible value is `"user"`. Here the call, its result and the final reply all sit inside this one assistant message.

**Pairing.** The result's `tool_use_id` repeats the call's `id`, `toolu_01Abc`, which is how the two blocks are matched.

**Arguments.** The `input` value is a JSON-encoded string and not an object, so it has to be decoded before `query` or `status` can be read.

**Origin of the tool.** Both tool blocks name where the tool comes from through `integration_name` and `mcp_server_url`.

**Files from tools.** This call returned only text. When the assistant creates a downloadable PDF, spreadsheet or slide deck through tool use, the file is listed in the message's `generated_files`, apart from the uploads in `files`. It is fetched with `GET /v1/compliance/apps/chats/generated-files/{claude_gen_file_id}/content`.

**Model.** The message has no model field. The chat-level `model` gives the model selected for the chat, which is `claude-opus-5` in this export. Legacy chats that never had a model recorded may return null.